Microsoft Foundry (hosted on Anthropic) makes fast mode available in the Messages API for a pair of models, Claude Fable 5.2 and Claude Mythos 5.2. Fast mode is a faster inference configuration of the same model, and Foundry exposes it under separate model IDs with a `-fast` suffix. For Claude Fable 5.2 the ID is `claude-fable-5-2-fast`. A request omits `speed` and targets a deployment of the fast mode model.